# Worked example: translating raw HTTP requests into Python SDK calls

A script makes the eight requests below by hand, and the task is to replace each one with a beta method of the Anthropic Python SDK.

```text
1  POST   /v1/vaults/{vault_id}/credentials
2  GET    /v1/vaults/{vault_id}/credentials
3  POST   /v1/vaults/{vault_id}/archive
4  DELETE /v1/vaults/{vault_id}
5  POST   /v1/memory_stores/{memory_store_id}/archive
6  DELETE /v1/memory_stores/{memory_store_id}
7  GET    /v1/files/{file_id}
8  GET    /v1/files/{file_id}/content
```

Requests 1 and 2 share a path under a vault, so both belong to the nested `credentials` resource and the verb decides the method. POST becomes `create(vault_id, **params)`, returning a `BetaManagedAgentsCredential`, and GET becomes `list(vault_id, **params)`, returning `SyncPageCursor[BetaManagedAgentsCredential]`.

The next pair acts on the vault itself. Request 3 is `archive`, which gives back a `BetaManagedAgentsVault`. Request 4 is `delete`, a distinct method whose result is a `BetaManagedAgentsDeletedVault`.

Memory stores repeat that split. Archiving in request 5 returns a `BetaManagedAgentsMemoryStore`, and deleting in request 6 returns a `BetaManagedAgentsDeletedMemoryStore`.

For the last two, the `/content` suffix is the difference. Without it the call is `retrieve_metadata`, which produces a `BetaFileMetadata`. With it the call is `download`, which produces a `BinaryAPIResponse`.

With `client` as the SDK client and `params` holding the new credential's request parameters, the translations are:

```python
client.beta.vaults.credentials.create(vault_id, **params)  # 1
client.beta.vaults.credentials.list(vault_id)              # 2
client.beta.vaults.archive(vault_id)                       # 3
client.beta.vaults.delete(vault_id)                        # 4
client.beta.memory_stores.archive(memory_store_id)         # 5
client.beta.memory_stores.delete(memory_store_id)          # 6
client.beta.files.retrieve_metadata(file_id)               # 7
client.beta.files.download(file_id)                        # 8
```